**Which options do the web tools take in the Claude Swift package? I'm building a recipe app and want results from a handful of cooking sites only.**

In Claude for Foundation Models, the beta Swift package for Apple's Foundation Models framework on OS 27, both `.webSearch` and `.webFetch` accept two optional settings. The first is a `domains` filter, which takes one of two forms: `.allowing([...])` or `.blocking([...])`. For your recipe app, `.allowing([...])` with the cooking sites is the form you want. The second is `maxUses`, as in this configuration:

```swift
ClaudeLanguageModel(
  name: .sonnet5,
  auth: auth,
  serverTools: [.webSearch(maxUses: 5)]
)
```

Both are server tools, meaning they run on Anthropic's infrastructure, and you configure them through `serverTools:` on the model.